**Q: I'm new to Claude Cowork and I keep typing the same preferences, like "keep it short" and "check our tracker first." Where can those live permanently?**

Put them in Instructions. Instructions are standing rules you write for how Claude should work, covering things like tone, formatting, which sources to check first and which conventions to follow. You set them at two levels yourself. Instructions for Claude apply to every task you run, and Project instructions apply only inside one Project, on top of the first set. Your organization may add a third level, Organization instructions, which an owner can set on Team and Enterprise plans. A preference like "keep it short" that should hold everywhere goes at the every-task level.